# Clinic: Python habits to replace when moving a Claude call to C#

Someone who learned the Claude API through the Anthropic Python SDK will reach for certain spellings when opening a C# project. Each of them has a C# form in the Anthropic C# SDK.

The project begins as a console app from `dotnet new console -n ClaudeQuickstart`. The SDK is added with `dotnet add package Anthropic`, and the contents of `Program.cs` are replaced:

```csharp
using Anthropic;
using Anthropic.Models.Messages;

var client = new AnthropicClient();

var message = await client.Messages.Create(new MessageCreateParams
{
    Model = Model.ClaudeOpus5_6,
    MaxTokens = 1000,
    Messages =
    [
        new UserMessageParam
        {
            Content = "Explain recursion with a cooking analogy.",
        },
    ],
});

foreach (var block in message.Content)
{
    if (block.TryPickText(out var textBlock))
    {
        Console.WriteLine(textBlock.Text);
    }
}
```

**Habit: `anthropic.Anthropic()`.** The C# class is `AnthropicClient`. It is still built with no arguments, like `new Anthropic()` in TypeScript and `anthropic.NewClient()` in Go.

**Habit: a model string.** Python passes `"claude-opus-5-6"`, and TypeScript does the same. The C# program above uses the constant `Model.ClaudeOpus5_6`, whose Go equivalent is `anthropic.ModelClaudeOpus5_6`.

**Habit: a dictionary for the message.** Python's `{"role": "user", "content": "..."}` becomes `new UserMessageParam { Content = "..." }`, and the example sets only `Content`.

**Habit: comparing a type string.** A reply is made of content blocks, and the program prints only those holding text. Python tests `block.type == "text"`. C# calls `block.TryPickText(out var textBlock)`, which yields `textBlock` for `Console.WriteLine(textBlock.Text)` to print.

The two `using` lines, `Anthropic` and `Anthropic.Models.Messages`, come first in the file.